A studio's pipeline engineer maintains one MCP server in TypeScript and another in Python. Both have a tool that deletes files, and he wants the host to know it is dangerous in either language.

The `build-mcp-server` skill's tool-design reference (`mcp-server-dev` plugin) shows how to set tool annotations, the hints a host uses for UX such as confirmation dialogs. TypeScript uses the `annotations` field of `server.registerTool`:

```typescript
server.registerTool("delete_file", {
  description: "Delete a file",
  inputSchema: { path: z.string() },
  annotations: { destructiveHint: true, idempotentHint: false },
}, handler);
```

Python passes them to the decorator:

```python
@mcp.tool(annotations={"destructiveHint": True, "idempotentHint": False})
def delete_file(path: str) -> str:
    ...
```

The reference also advises marking every read tool `readOnlyHint: true`, which a host may auto-approve, and pairing this with the read/write split advice in `build-mcpb/references/local-security.md`.